**Giving a plugin to one group before everyone else**

To try a plugin with a small set of members in a Claude Enterprise organization, leave its organization-wide value at `not_available` and give only the pilot group a setting of its own, for example `auto_install`. Members outside the group do not receive the plugin. Two calls do the work: one finds the group's `rbac_group_` ID, and the Plugins API call after it uses that ID as `{target}`.

```
GET  /v1/organizations/rbac_groups
POST /v1/organizations/plugins/{plugin_id}/installation_settings/{target}
```